To have Claude pick up an interrupted response, a client sends back two things: the complete blocks it received and a resumption token. Such a token can be returned when a Claude API response stops with `pause_turn`, runs into the server timeout, or reaches `max_tokens`. Claude then carries on from its stopping point. The feature is Resumable Messages, released in beta on December 22, 2026 and used with the `resumption-2026-10-08` beta header.